ClickUp, a project management and collaboration product, has a listing in the Claude marketplace on claude.com, at claude.com/marketplace/plugins/clickup. The listing carries the tagline "Project management & collaboration for teams & agents" directly under the ClickUp name. It also offers an "Add to Claude" option, a link that opens in a new tab.